**Q: I'm new to this and care more about earning yield than about charts. Someone told me the OKX plugin for Claude can show that side of the exchange too. Is that true?**

That's correct. The connector in OKX-Global-ATK-Simple, a plugin in the Claude marketplace, lets you explore yields and terms for two groups of OKX products. One group is structured products, where the listing names Dual Investment. The other is earn offerings, which the listing spells out as flexible savings, on-chain staking and lending. Keep in mind that the connector's access to OKX is read-only: you can have Claude look up what these products yield and on what terms, which is a matter of viewing information only.